**Decision guide: which Zoom classic scope lists the user call you need?**

Several of Zoom's classic OAuth scopes (the named permissions an app requests) give read access to user information, and their API lists differ greatly in size. This guide follows the classic scopes reference in the Zoom plugin for Claude, found in anthropics/knowledge-work-plugins. Start from the calls your app makes.

**The app only calls Get a user.** `user_info:read`, described as "View user info", is associated with that API and no other.

**The app needs the user's ZAK token.** Look to `user_zak:read` ("View user's zak token"). Its single API is Get the user's ZAK. That call is not in the lists for `user_info:read`, `user_profile` or `user:read`.

**The app needs the user record plus permissions, a token, schedulers or assistants.** `user_profile` ("View your profile information") has five APIs: Get a user, Get a user's token, Get user permissions, List user schedulers and List user assistants.

**The app needs more than those five.** `user:read` ("View your user information") lists 15 APIs. It contains all five from `user_profile` and adds ten others:

- List users
- Get user summary
- Get user settings
- Get a user presence status
- Check a user email
- Check a user's PM room
- List a user's collaboration devices
- Get collaboration device detail
- Get meeting summary templates
- Get Meeting Template detail

An app that calls both Get user settings and Get the user's ZAK therefore draws on two lists, since the first call appears under `user:read` and the second under `user_zak:read`.